**Q: I just installed the partner-built Zoom plugin for Claude and noticed a skill called `scribe`. I assume it's a command I run to start a transcription?**

No, `scribe` is not meant to be run by the user. In the Zoom plugin, found in Anthropic's knowledge-work-plugins GitHub repository, its frontmatter reads:

```yaml
name: scribe
user-invocable: false
```

It is a background reference skill for Zoom AI Services Scribe, Zoom's service for transcribing media files. Its description says to use it after a request has been routed to a transcription workflow, when the work involves uploaded or stored media, Build-platform JWT auth, fast mode transcription, batch jobs or transcript pipeline design.